To stop runaway jobs, a developer of a chess-tournament pairing tool wrote a watchdog that kills her Claude Sonnet 5.5 coding agent a few minutes after the requested change lands. She runs the agent at `max` effort, and it keeps inspecting work it has already completed.

Effort is the parameter that governs how much thinking, tool calling, and self-verification a Claude model does. At the `xhigh` and `max` levels, Claude Sonnet 5.5 can start its own rounds of review after finishing a task, and those rounds take more time and tokens.

Anthropic publishes a prompt for this case. In the Prompting Claude Sonnet 5.5 guide, she finds the text under "Thoroughness at `xhigh` and `max` effort" and adds it to her system prompt, which keeps the extra work on the task.